A consultant named Ingrid has never written a plugin agent and wants a pattern to copy for showing when it should be used and how it should work.

The sample `code-reviewer` agent in the create-cowork-plugin component schemas, in Anthropic's anthropics/knowledge-work-plugins repository, shows that pattern. Each `<example>` block in its description holds a Context line, a user message, an assistant reply and a `<commentary>` explaining why the agent triggers:

```markdown
<example>
Context: User is about to merge a PR
user: "Review this before I merge"
assistant: "Let me run a comprehensive review using the code-reviewer agent."
<commentary>
Pre-merge review benefits from the agent's structured analysis process.
</commentary>
</example>
```

After the frontmatter, the Markdown body opens with the role ("You are a code review specialist...") and then sets out core responsibilities, an analysis process and an output format. Ingrid can keep these parts and fill them with her own subject.